When a Managed Agents sandbox is started by a webhook rather than by a polling process, the claude-quickstarts repository has five provider demos to follow: `cloudflare-containers/`, `cloudflare-worker/`, `daytona/`, `modal/` and `vercel/`. For any of them, the provider's README walks through setting up, deploying, registering `session.status_run_started` as a webhook in the Console, and running a test. Two secrets, the environment key and the webhook secret, are kept in that provider's secret store, never in repository files. All five use one agent and one environment, which `ant apply --yes .` creates when run from `webhook-demo/`, where they are declared.